A developer of a research-paper summarizer wrote a keyword router that spots "PDF" in a request and pastes extraction instructions into the prompt. With Agent Skills, packaged directories of instructions that Claude loads on demand, Claude does this step itself. When a request matches a Skill's description, Claude triggers the Skill by reading its main instruction file, `SKILL.md`, through bash. Given "Extract the text from this PDF and summarize it" and a custom Skill named `pdf-processing`, the call is:

```bash
cat pdf-processing/SKILL.md
```

The file's contents come back as the tool result, which is the moment the instructions enter the context window. Claude then works through the task by following them. The developer can drop the router, put the extraction guidance in `SKILL.md`, and describe in the Skill's `description` field when it applies.